**Q: I'm trying to work out how the pieces of Anthropic's corporate-legal plugin connect on a deal. When I build the material contracts schedule, what does it start from, and where does its work go afterward?**

The `material-contract-schedule` skill in anthropics/claude-for-legal lists two handoffs, one inbound and one outbound. Its input is the contract-level findings from diligence-issue-extraction. The skill applies the purchase agreement's Material Contract definition to those findings to decide which contracts belong on the disclosure schedule. On the way out, it hands consent items to closing-checklist, where they go on the checklist. Those items come from the skill's consent tracking overlay, an internal table recording which scheduled contracts require consent.